**`output_config.effort` on Claude Opus 5.6**

The `output_config.effort` field sets the effort level of a Messages API request. On Claude Opus 5.6 its default is `medium`. Claude Opus 5, 4.8, 4.7, 4.6 and 4.5, and Claude Sonnet 5.5 and 5, default to `high`, so a migrated request that leaves the field out runs one level lower. Set it to `high` to preserve the old level, or test several levels. Java and PHP spell it `outputConfig.effort`; C# and Go use `OutputConfig.Effort`.

```json
{
  "model": "claude-opus-5-6",
  "max_tokens": 4096,
  "output_config": { "effort": "high" },
  "messages": [{ "role": "user", "content": "..." }]
}
```